**Design note: storing recent cost data from the Claude Enterprise Analytics API**

**Context.** Our warehouse job pulls cost and usage reports for our Claude Enterprise organization from the Claude Enterprise Analytics API, grouped by `product`, and requests recent days again on each run.

**Decision 1: replace rows, never merge them.** Rows that the API cannot tie to a known product carry `product: null`, and some usage and cost from the most recent hours can sit there. A later data refresh gives it a product. If we merged a new pull into an old one, a charge could remain under `null` while also appearing under, say, `chat`, and we would count it twice. Each run therefore deletes the stored rows for the days it re-requests and writes the new response in their place.

**Decision 2: tolerate a gap in per-user reports.** That same recent usage has no user yet, so `user_usage_report` and `user_cost_report` omit it. The refresh that fills in the product also fills in the user, when one exists. Per-user totals for the latest hours can trail product-grouped totals, and our reconciliation check allows for this.

**Decision 3: keep money in decimal columns.** Amounts come back as decimal strings denominated in cents: `"41280.000000"` is $412.80 USD. We parse them as decimals, divide by 100 for display, and avoid binary floats because our sums might pass several million dollars.

**Decision 4: one request budget for all jobs.** The rate limit is set per organization, with a default of 60 requests per minute spread over all of this API's endpoints. Issuing a second key would add no capacity. All jobs go through one scheduler, and we will contact our Anthropic account team about the limit if backfills outgrow it.